**Opening a past Claude invoice**

A subscriber who needs proof of payment for a web-purchased Claude Pro, Max, or Ultra plan can open any invoice from inside the app. The route begins at the name or initials shown at the lower left, where the menu offers "Settings". From there, the Billing page holds a part labeled Invoices, and pressing "View" beside the wanted entry displays it. Plans bought through Claude for iOS or Android keep their receipts in the app store account instead.